Halfway through a project that lets an AI application query a library's catalog, Jonas notices that his code tangles two concerns: what the messages mean and how they travel. He wants a clean way to divide the work with a teammate.

The Model Context Protocol (MCP) already draws that line, since it consists of two layers. The data layer, conceptually the inner one, defines the JSON-RPC based protocol for client-server communication, including discovery and primitives such as tools, resources, prompts and notifications. The transport layer, conceptually the outer one, defines the mechanisms and channels for exchanging data, including connection establishment, message framing and authorization. Jonas can take the inner data layer and define what the catalog offers, while his teammate handles the outer transport layer.